A developer-relations engineer wants agent instructions for her company's library to be findable from the company's own web address.

URL-based discovery of skills addresses this. About a month after Vercel launched skills.sh, its registry for agent skills, someone at Cloudflare published a spec for finding skills on a domain at a path something like:

```
/.well-known/skills
```

Andrew Qu, Vercel's Chief of Software, thought it was a great idea. Because he maintains a popular installer, `npx skills`, he was able to implement it right away. In parallel, he watched the proposal move up the official spec progression. Qu cites the episode as the origin of the pattern for web discovery of skills.